**A plugin's `hooks` directory in Claude Desktop SSH remote sessions**

A plugin's `hooks` directory is copied to the SSH host along with the rest of the plugin, and the hooks in it then run on the host. This includes plugins that users add themselves. It requires Claude Desktop 7.37095.0 or later, with macOS or Linux on both the user's device and the host. In Claude Desktop 20.3155.0 or later, the hooks that the plugin's manifest declares also go to the host and run there.